The tokenizer of Claude Haiku 5.5 is the newer one that Claude 4.7 and later models also use. A tokenizer is the component that splits text into tokens, the units in which prompt length, output limits and cost are measured. Because Claude Haiku 5.5 shares this tokenizer with those later models, it counts text differently from its predecessor: a given input comes to approximately 30 percent more tokens than on Claude Haiku 4.5.